**Q: I don't have any of these documents handy today. I think I can skip the upload in Claude for Manufacturing onboarding and add files later, is that so?**

That's right. The bulk document intake step of the `onboarding` skill is both skippable and re-runnable. Saying something like "I don't have any of that" ends the step, and every later setup question is then asked of you directly rather than as a confirmation of something found in a file. If you turn up documents afterwards and say "Here's more", the intake step runs again, but over the new files only, not over anything you supplied before.